Claude Tag works in two places with different visibility: channels and direct messages (DMs). In a channel the work happens in the open, and everyone in that channel reads whatever Claude posts. In a person's DM the work is private, and only that person sees what Claude sends. The DM is also where Claude can use tools the person has connected to their own account, such as their calendar, email or docs.